Legal operations manager Kofi has watched compliance findings get buried in chat threads, and three months later nobody can say which fixes were finished. He wants the results of the team's next regulation review to sit in a file he can reopen and keep current.

The reg-gap-analysis skill, part of the ai-governance-legal plugin in Anthropic's claude-for-legal repository, instructs Claude to save its output as a dated markdown document. Inside it, the remediation plan table doubles as a tracker, with the status updated as each item closes. The table for must-do items has this shape:

```markdown
| Gap | Fix | Owner | Due | Status |
|---|---|---|---|---|
| [gap] | [specific fix] | [name] | [date] | [ ] |
```

Kofi keeps the dated document on file and changes the Status column whenever an owner completes a fix.